A terminal window closed too early, and the identifier that a developer at an aquarium-supply store needed went with it. Running the registration script a second time only returns an error with `error.details.error_code` set to `storage_already_registered`.

The script registers a Google Cloud Storage bucket through the Admin API for customer-owned storage, part of Enterprise Frontier Safeguards (beta) on Claude Platform. The first run created an External Storage, Anthropic's record of the bucket, and the error means the organization has already registered this bucket. A different bucket name isn't needed. The existing record can be looked up:

```
GET /v1/organizations/external_storage
```

The developer finds the External Storage for this bucket in the result, copies its `id` (a value like `estrg_01SDCCSbTxrXDpWc1phhtcfK`), and carries on with the remaining setup steps using that `id`.